The internal communications lead at a retail chain, Samira, wants the assistant in Slack to carry the company mascot's name and picture, with a different handle in the warehouse workspace. She has combed the admin pages looking for the option.

There isn't one to find. With Claude Tag, the Claude app's name, @-handle, and avatar in Slack are the same in every workspace, and no rename or rebrand setting exists.

What can differ between workspaces and channels is how Claude works. Custom instructions are standing guidance read in every session at a scope (a channel, a workspace, or the whole organization), suited to team conventions and output formats. An Owner can set them for any scope, with settings at `claude.ai/admin-settings/claude-tag`. Samira's warehouse workspace can therefore get its own conventions, while its staff still see the same Claude name, handle, and avatar as everyone else.